**Seeing "accepted risk" and "reason" in a refusal**

A refusal on the claude.ai Security posture page may mention an "accepted risk" and a "reason" where "attestation" and "comment" would be expected. Those substitutions occur when the item is an accepted risk on an automatic control or an information-only control. Phrasing and language can vary in other ways too, so meaning and timing are the guide to identification: a hidden comment reported after clicking **Attest**, or an unloadable comment reported while **Attest** is unavailable. These are the page's two comment-related refusal messages.